**Worked example: Claude Code fixes a failing test from the terminal**

A demonstration on Anthropic's Claude Code product page shows a routine bug fix done in a terminal session. The developer types, "the login test fails in CI, can you fix it?" Claude Code first reads the failed log with a command line tool:

```
Bash(gh run view 482136 --log-failed)
FAIL login.test.ts: 401 Unauthorized
```

It then changes one line of `src/auth/request.ts`:

```
 async function request(url) {
-  const { token } = session
+  const { token } = await refresh(session)
   return fetch(url, withAuth(token))
 }
```

Its report reads: "The token expired mid-test. It now refreshes first."

The developer never left the terminal, which is where Claude Code runs. It works next to a preferred IDE and other development tools with no change of workflow required, and it extends its own capabilities by using command line tools like Git and MCP servers like GitHub. Anthropic says that these connections reach deployment, database, monitoring, and version control tools, and that the effect is to enhance the stack a developer already has instead of introducing another interface.

A one-line fix is the smaller kind of job. Anthropic says that Claude Code handles routine work such as bug fixes and testing, and also larger, long-running, asynchronous jobs such as refactors and new features. Simon Last, a co-founder quoted as a customer, said that his team decides what needs to happen and smooths the process so that Claude Code can build and verify end-to-end, a change he called moving the team "up a level." He added that keeping as many Claude Code instances busy as possible is now a big part of his job.